# Code review: sandbox settings for Claude Code

A developer wants Claude's shell commands to stay within Claude Code's Bash sandbox, apart from Docker Compose, which fails inside it. The proposed `~/.claude/settings.json` reads:

```json
{
  "sandbox": {
    "enabled": true,
    "excludedCommands": ["docker *"]
  }
}
```

**Comment 1: the pattern is wider than the need.** `sandbox.excludedCommands` is the right setting for a program that fails in the sandbox, but whatever it excludes runs with no sandbox limits. Approval then follows the permission rules and permission mode, so a prompt may never appear. Claude can also change a script or Docker Compose file beforehand and run it unsandboxed. Each pattern should be as narrow as the program allows, and only `docker compose` is needed here.

**Comment 2: retries can still leave the sandbox.** Claude can, by default, ask to rerun a command unsandboxed. Setting `sandbox.allowUnsandboxedCommands` to `false` turns on strict sandbox mode, which keeps those retries sandboxed. Excluded commands and commands that the developer types after `!` can still run outside.

**Comment 3: a broken sandbox does not stop the session.** If the sandbox fails its startup check, the default is to run Claude's commands unsandboxed. With `sandbox.failIfUnavailable` set to `true`, Claude Code refuses to start in that situation.

The revised file:

```json
{
  "sandbox": {
    "enabled": true,
    "excludedCommands": ["docker compose *"],
    "allowUnsandboxedCommands": false,
    "failIfUnavailable": true
  }
}
```